**A mode flag placed late is not read by the MCP Inspector launcher**

Argument order matters when you choose a client in the MCP (Model Context Protocol) Inspector. As soon as the launcher meets something that isn't one of its own flags, such as a server command or a client option, it quits parsing and passes the rest along untouched. A mode flag written after that point is therefore forwarded rather than interpreted by the launcher. Put `--web`, `--cli`, or `--tui` directly after `mcp-inspector`, ahead of every other argument.